Carla handles software rollout for a large retailer. Her onboarding email asks engineers to sign in to Claude Code with an Anthropic account, but an email is only a request, and she wants the tool itself to insist on it. The setting `enforceAnthropicSignIn` makes it a requirement. It requires a claude.ai login on Anthropic's API, or an Enterprise Admin Console sign-in.

This key can go only in managed settings, the configuration the organization deploys, so Carla adds it there. It isn't available in an engineer's `~/.claude/settings.json` or in a project's `.claude/settings.json` or `.claude/settings.local.json`. If she also wants claude.ai logins pinned to the retailer's own organization, that is a separate key, `forceLoginOrgUUID`, which only managed settings enforce.